**Claude Approvals and merges without human review**

Claude Approvals doesn't guarantee human review of a GitHub pull request in every configuration. If the **Claude Approvals** check is optional in GitHub, or the policy file is in observe mode rather than enforced, a pull request can merge with no person reviewing it. Requiring the check and enforcing the policy closes those two gaps, but some policy settings, such as `seats: 0`, still let a change merge unreviewed. Repository administrators and security reviewers should check how the policy and the GitHub settings work together before enforcing.